One configuration file drives every request in a property manager's tenant-email triage service. Routine messages go to `claude-sonnet-4-6`, lease disputes go to `claude-opus-5-5`, and a single shared setting is meant to make both reason in the same way.

Both models support thinking on the Claude API, where Claude reasons through a problem before it answers and the `thinking` field configures it. Support doesn't mean identical handling, though. Each model has its own behavior for each value of `thinking`, so a value can't be assumed to do on one model what it does on another.

The developer should store the `thinking` value next to each model ID and confirm what that model does with it before routing traffic there. A test request helps: `usage.output_tokens_details.thinking_tokens` in the response shows how many of the billed output tokens went to thinking.